Small Claude API prompts cost fractions of a cent, so a readable log line benefits from several decimal places. A prompt of 1,234 input tokens for `claude-opus-5-6`, at $4 per 1M input tokens, has an estimated input cost of $0.004936, which prints as `Estimated input cost: $0.0049` when rounded to four places. In TypeScript the rounding is done by calling `toFixed(4)` on `estimatedInputCost`, the value computed from `countResponse`, the result of `client.messages.countTokens`.

```typescript
const estimatedInputCost = countResponse.input_tokens * 0.000004;
console.log(`Estimated input cost: $${estimatedInputCost.toFixed(4)}`);
```